Legal Clinic is a Claude plugin that handles client intake, deadline tracking, case memos, and supervisor review queues. Supervisors set a "pedagogy dial" for each practice area, and that setting controls how much the plugin does versus how much the student does. Anthropic states in its Claude for the legal industry guide that Legal Clinic is built within ABA (American Bar Association) Formal Op. 512.